Lucía's customer-feedback summarizer works on her laptop, where the credential for Claude sits in a local `.env` file. To deploy, she plans to copy the whole folder, that file included, to her cloud host.

A safer route exists. The best practice for a Claude API key is to inject it into the application through an environment variable, and in cloud environments encrypted secret storage is preferred over dotenv files such as `.env`. Lucía should add the key to her provider's secret management solution and let it pass the key to the app as an environment variable, which avoids sharing it inadvertently. The exact steps depend on the host, so she should follow the provider's own documentation, whether that is AWS, GCP, Azure, Vercel or Heroku. Some providers offer more than one way to inject environment variables securely.